"How fast does it need to be?" the engineer asked. Marcus, who manages an internal help tool for warehouse staff, could only answer "faster than now." The tool is a lead Claude agent with helper agents, and nobody has a figure in seconds.

That case fits latency pressure, from the Claude Cookbook's Python notebook on multi-agent latency. Every agent sees a shared elapsed-time line, and one sentence saying that time matters ends the lead's prompt and each helper's brief. The cookbook recommends it when sooner is simply better and you have no number in mind, and it needs no tuning:

```python
result = await run_team(QUESTION, latency_pressure=True)
```

The authors' experience is that the effect on answer quality is small, but the notebook does not measure this, so Marcus should check on his own warehouse questions. The notebook defaults to `claude-fable-5-1`; Claude Opus 5 and earlier are not fully tested.